**Telling "the API said no" apart from "the response had the wrong shape"**

*I'd like separate handling for those two in my Rust service, with a special path for rate limits.*

A failed call in the Anthropic Rust SDK (beta) returns a `CallError`, and your two cases map to two variants. `CallError::Api` holds an error from the API. `CallError::Decode` means the response didn't match its type. For rate limits, compare the API error's `kind()` with `ApiErrorKind::RateLimit` in a match guard:

```rust
match client.messages().create(params).await {
    Ok(message) => println!("{}", message.text()),
    Err(CallError::Api(error)) if error.kind() == ApiErrorKind::RateLimit => {
        eprintln!("Rate limited: {error}");
    }
    Err(CallError::Decode(error)) => eprintln!("{error}"),
    Err(error) => return Err(error.into()),
}
```

The last arm passes along everything else, including API errors that aren't rate limits.